**Why a second code exchange for a linked profile can behave differently**

Sending an already linked customer back to the approval page can leave you with the same connection ID, a new connection ID, or an `invalid_grant` error. To predict which, compare the scopes on the current connection between your user profile and the customer's Claude organization, such as `billing:attribution`, with the scopes being approved now. In Linked billing, a beta feature of Claude Platform that bills Claude API requests to customers, this case is called a customer approving again.